**The `computer_20251124` tool and Claude Opus 5.6**

`computer_20251124` is a computer use tool that Claude Opus 5.5 accepts on Amazon Bedrock. Claude Opus 5.6 returns a 400 error for it. Developers who use this tool must move to the `computer_toolset_20260801` toolset. Changing the identifier is only part of the migration, because the agent loop also has to be updated for the toolset.